An identity administrator at a logistics company reviews Claude Desktop's Microsoft 365 connector. He prefers the standard one-hour Microsoft tokens that his team knows, and wants the connector to keep using them.

Claude Desktop v1.49585.0 (2026-09-08) gave him that choice. In `managedMcpServers`, the managed list of MCP servers, the built-in Microsoft 365 entry (`"server": "microsoft365"`) began accepting `continuousAccessEvaluation`. The default, `enabled`, makes the connector request Microsoft Graph tokens capable of Continuous Access Evaluation, which live up to about 28 hours. The value `disabled` keeps standard one-hour tokens, so he must set it explicitly. The relevant fields of the entry look like this:

```json
{
  "server": "microsoft365",
  "continuousAccessEvaluation": "disabled"
}
```

The switch is not immediate. A change applies only to tokens issued after the connector next starts.